# PowerPoint, Excel and PDF Rules Compared in the applying-brand-guidelines Skill

The applying-brand-guidelines skill, an example custom skill in Anthropic's claude-cookbooks repository, packages branding instructions for Claude around a fictional company, Acme Corporation. Three formats get their own document standards, and each set is split into two groups of rules.

| | PowerPoint | Excel | PDF |
|---|---|---|---|
| Rule groups | Slide templates, layout rules | Cell formatting, chart defaults | Page layout, section formatting |
| Margins | 0.5 inches on all sides | Not specified | 1 inch on all sides |
| Charts | Brand colors exclusively | No 3D effects or gradients | Not specified |

**PowerPoint** is organized by slide type. There are four templates: a title slide, a section divider, a content slide and a data slide for charts and graphs. No slide may hold more than 6 bullet points.

**Excel** is organized by cell role. Headers go in row 1, set in bold white text on Acme Blue, the brand's primary blue (#0066CC). Borders are thin and Neutral Gray, and alternating rows are shaded light gray (#F8F9FA) to aid reading.

**PDF** is organized by position on the page. The header places the company logo at left, the document title in the center and the page number at right. The footer places the copyright notice at left, the date in the center and the classification at right. Line spacing is 1.15, and each paragraph is followed by 12pt of space.

Margins are the easiest values to confuse between formats: a slide gets half an inch, while a PDF page gets a full inch.